If an Etsy seller says the photo does not match the option a buyer chose, or wants variation photos, listing photos can be linked to variations. With that link in place, picking a colour or style changes the picture the buyer sees. The Claude marketplace plugin Variations & Personalization for Etsy does this linking through a skill called `option-photos`.